**Briefing: Anthropic's Finance & Accounting plugin**

The Finance & Accounting plugin lives in Anthropic's GitHub repository anthropics/knowledge-work-plugins. It is primarily designed for Cowork, Anthropic's agentic desktop application, and it also works in Claude Code. The plugin supports six kinds of work: month-end close, journal entry preparation, account reconciliation, financial statement generation, variance analysis and SOX (Sarbanes-Oxley) audit support.

Its contents come in two groups, slash commands and skills. The five slash commands are:

- `/journal-entry`
- `/reconciliation`
- `/income-statement`
- `/variance-analysis`
- `/sox-testing`

The six skills, which cover accounting methods and practices, are:

- `journal-entry-prep`
- `reconciliation`
- `financial-statements`
- `variance-analysis`
- `close-management`
- `audit-support`

Two names appear in both lists. `reconciliation` and `variance-analysis` each exist as a skill and, with a leading slash, as a command.

The plugin's README attaches a warning marked as important. It says the plugin "assists with finance and accounting workflows but does not provide financial, tax, or audit advice." It also sets a condition on how results are used: "All outputs should be reviewed by qualified financial professionals before use in financial reporting, regulatory filings, or audit documentation." An income statement or a set of testing workpapers that the plugin generates therefore needs that professional review before it goes into any of those three uses.